**Q: I typed `@claude review` in a comment on a diff line and nothing happened. Then I edited an older comment to say it, and still nothing. We also tried having a bot post it. What are the rules?**

None of those three routes works. A Code Review comment command such as `@claude review` takes effect on a GitHub pull request only when all of these hold:

- It is a new top-level pull request comment, not an inline comment on a diff line, the body of a review, or an edit of an earlier comment.
- You have write, maintain, or admin permission on the repository. Claude checks this with GitHub for each commenter, and comments from bots don't start reviews.
- The pull request is open.
- The whole command sits on one line at the start of the comment.